"I teach in Oregon, and I need a lesson on theme for my seventh graders," a middle school teacher types. He wonders whether he must also spell out which standards his state uses.

In Claude for Teachers, the `k12-lesson-plan-creation` skill's reference file for English language arts (ELA) tells Claude to scan the conversation for a state signal before asking anything. A signal can be a state name, a state-specific code such as TEKS, SOL, OAS or CA-CCSS, or a phrase like "I teach in [state]." His opening sentence qualifies.

When a signal is found, Claude is to store it as state = [state name], pass it as the jurisdiction in the Learning Commons Knowledge Graph standard lookup, and update the default standard framework to match. The detected state's framework then overrides CCSS, the framework that the skill otherwise applies by default.